Suppose a team keeps its Claude Code plugin marketplace in the GitHub repository `acme-corp/claude-plugins` and wants every clone of its project to know about it, with the code formatter switched on. Two keys in the shared `.claude/settings.json` do this: the marketplace is registered as `acme-tools` under `extraKnownMarketplaces`, and the plugin is set to `true` under `enabledPlugins`.

```json
{
  "extraKnownMarketplaces": {
    "acme-tools": {
      "source": { "source": "github", "repo": "acme-corp/claude-plugins" }
    }
  },
  "enabledPlugins": { "code-formatter@acme-tools": true }
}
```

Two steps remain for each teammate. Trusting the project folder itself activates the marketplace entry, and an externally sourced plugin, such as one from GitHub, needs a one-time install per person.